For companies that serve Claude to their own customers, the platforms troubleshooting guide is the reference for problems with Enterprise Frontier Safeguards (EFS), which is in beta on Claude Platform. Its scope is three situations: EFS rejects a change, a control is absent, or an error code is returned. An admin working on either the organization that carries customer traffic or the separate internal organization used by staff can look up those cases in it.